"Authentication failed" is all that a library's catalog-tagging worker on an Azure VM logs when it swaps its Microsoft token for Claude API access, and its developer has been changing settings at random. That `401` `authentication_error` response from Workload Identity Federation (WIF) is opaque: it names no cause. The deny reason is recorded in the Claude Console on the authentication history page, `platform.claude.com/keys/workload-identity?tab=history`, so that page comes first. Next, the developer decodes the Microsoft Entra token and works through the four most common Azure-side causes. The `iss` claim may differ from the registered `issuer_url`. The span from `iat` to `exp` may exceed the issuer's `max_jwt_lifetime_seconds`. The `aud` claim may differ from the federation rule's `audience`. Finally, the rule may match on a claim name that the token does not carry.